`env` in the `inference.credentials` block decides the name under which a model gateway key is stored on a Kubernetes install of self-hosted Claude Managed Agents. With `env: { var: LLM_GATEWAY_KEY }`, the key goes into the `cma-server-upstream` Secret as `LLM_GATEWAY_KEY`, and the server chart passes that variable on to the servers. (The Secret has another name with `earlierNames: true`.) The variable name takes capital letters, digits, and underscores. A name that the chart or the server already uses for another purpose, such as `HTTPS_PROXY`, is refused by the chart.